Aisha moves between tools all day on one workstation. She writes code in VS Code, runs quick tasks in a terminal, and uses the desktop app for longer jobs. She keeps a checklist reminding herself to install every new add-on three times, once per tool.

The checklist is unnecessary for Claude Code plugins installed at user scope, the scope that enables a plugin for you in every project on the machine. The terminal, the desktop app's local sessions, and the VS Code extension on one computer read the same settings files. A plugin installed at user scope in any one of them is available in the other two.

Aisha can choose **Install for you** in the VS Code extension, and the plugin is then available in her terminal and her local desktop sessions too. This doesn't extend to cloud sessions, where plugins installed on her computer at user or local scope aren't available.